Two prefixes distinguish the workspace identifiers in the Anthropic Terraform provider's Claude Tag data for Slack. A value beginning with `T`, like `T0123ABCD`, is the identifier Slack itself uses, and `slack.workspace_id` returns it. A value beginning with `slws_` is the workspace's other identifier. When the `anthropic_beta_claude_tag_slack_workspace` data source names a workspace as the level that the `enabled` setting comes from, it uses the `slws_` form, in the String attribute `slack_workspace_id` under `sources.enabled.slack_workspace`.